**The `<planning>` block in the Claude Cookbook synthetic test data recipe**

The `<planning>` block is the plan that Claude writes when generating test values in the Claude Cookbook recipe "Generate synthetic test data for your prompt template", a Python notebook that uses `claude-sonnet-5-5` through the Claude API. It has two parts. The first summarizes the prompt template and what its creator wants from it. The second goes through each variable, meaning each `{{placeholder}}` in the template, and describes who would supply it in production and what a realistic value looks like.